Dynamic privilege adjustment based on task requirements is the Enterprise tier of privilege scoping (the control over when permissions apply and how long they last) in Anthropic's guide "Zero Trust for AI agents". An agent's permissions are elevated only when a specific task requires them and return to baseline after the task completes, and all privilege changes are logged. The guide likens this to an operating system that prompts for an administrator password and then goes back to standard permissions.